**Q: Our team already builds on Managed Agents, so I assumed I could hand an agent the SDK's computer toolset and let it control a desktop. Where do I turn that on?**

There's nothing to turn on, because Managed Agents doesn't support it. Neither the computer toolset nor the browser toolset from the Python and TypeScript SDKs is available there. Both toolsets are supported through the Messages API, in beta and on select models.

To use the computer toolset, make Messages API requests from your own application. You supply the driver, the code that operates the desktop. The SDK runs the checks you configure, such as the `confirm` approval callback, forwards each call that passes to the driver, and builds the `tool_result`. The SDK's tool runner can run the agentic loop for you.